**`--base-dir` and `--capacity` across a runner fleet**

`--base-dir` and `--capacity` are flags on the runners of a Claude Code self-hosted environment, the feature (in public beta on Team and Enterprise plans) that runs cloud sessions on runners you deploy inside your own network. Together the two flags determine where a session's repository is checked out. Give every runner in one environment the same value for each flag, and don't build either value from something specific to a host, such as an instance ID or a hostname. Set both flags explicitly on the command line so that neither one relies on a default.